**Cheat sheet, please: when is `is_error` true?**

*Onboarding a teammate to our Claude API agent and want the rule short enough for a code comment.*

The `is_error` field on a `tool_result` block is `true` in two situations, and both involve client tools, the ones that your code executes:

1. The tool threw while running, for instance on a network error while fetching weather data.
2. Claude's call was invalid, for instance because required parameters were missing.

Server tools, which Claude runs internally (web search is one), are outside the rule. You never send `is_error` results for them, because the API returns their errors inside the tool's own result block. A comment that fits: "Set `is_error: true` when a client tool throws or the call is invalid; send no error result for server tools."